**Two places where advisor problems surface**

Error handling for the Claude API's beta advisor tool needs two paths. If the executor (the request's model) and the advisor (the model it consults) form an invalid pair, the whole request is refused with `400 invalid_request_error`. If an individual consultation fails, the reason appears inside the response's `advisor_tool_result` block: `max_uses_exceeded` once the `max_uses` cap is passed, or else `prompt_too_long`, `too_many_requests`, `overloaded`, `unavailable`, `execution_time_exceeded` or `model_not_found`. Those seven strings are the `error_code` values of the `advisor_tool_result_error` content type.